# Worked example: sending an in-memory PDF to Claude from Ruby

A reporting job builds a PDF in memory and holds the result in a Ruby variable named `pdf_bytes`. Nothing has been written to disk, and the team wants `claude-opus-5-6` to pull out the main findings. The Claude Files API handles this through `client.files` in the Anthropic Ruby SDK, which needs version 1.64.0 or later and no beta header.

**Upload the content.** `Anthropic::FilePart` wraps the data and attaches a name and a content type. Content that is already in memory is given as the first argument, with `filename:` and `content_type:` beside it:

```ruby
file = client.files.upload(
  file: Anthropic::FilePart.new(pdf_bytes, filename: "weekly.pdf", content_type: "application/pdf")
)
```

This fits how the SDK treats strings. A plain `String` is taken as what the file contains, and the SDK never opens it as a location on disk. The same rule would work against a developer who passed `"weekly.pdf"` as the content, since those ten characters would become the uploaded file. Files on disk call for a `Pathname` instead.

**Refer to the upload by its ID.** The object that `upload` returns has an `id`. A document content block carries that value as `file_id` inside a source of type `"file"`, and it sits in the user message's `content` array next to the instruction:

```ruby
message = client.messages.create(
  model: :"claude-opus-5-6",
  max_tokens: 16000,
  messages: [{
    role: "user",
    content: [
      { type: "document", source: { type: "file", file_id: file.id } },
      { type: "text", text: "List the main findings in this report." }
    ]
  }]
)
```

The request names the PDF only through `file.id`; the variable `pdf_bytes` does not appear in it.